Overview, Details and Scores are the first three sections of the profile template in the contact-research skill of the Common Room plugin (anthropics/knowledge-work-plugins). Overview runs two sentences and covers who the person is, their role and their relationship status. Details looks like this:

```
**Details**
- Title: [title]
- Company: [company]
- Email: [email]
- LinkedIn: [URL]
- Other profiles: [Twitter/X, GitHub, CRM link if available]
```

Scores, shown if Common Room returned any, gives all scores as raw values or percentiles.